An IP paralegal learns that a takedown dispute has settled and wants it off the working list, while keeping the file readable in case questions come up later. Anthropic's claude-for-legal repository handles this in its ip-legal plugin with an archive command:

```
/ip-legal:matter-workspace close zenith-dmca
```

The steps run in order. The plugin confirms that `matters/<slug>/` exists, adds a "Closed" entry with today's date to that matter's `history.md`, and then moves the folder to `matters/_archived/<slug>/`. Nothing is deleted. One more step applies only when the closed matter was the active one: the `Active matter:` line in the practice-level CLAUDE.md is set to `none — practice-level context only`, so no skill keeps pointing at a matter that has been archived.